"Real-world code modernization use cases" is a chapter of Anthropic's Code Modernization Playbook. It opens with the claim that code modernization removes the technical barriers that prevent organizations from implementing innovative customer experiences and operational improvements. The chapter then presents four use cases that teams can apply with agentic coding tools like Claude Code: language migration, platform modernization, architecture transformation and integration modernization.